**Seeing what changed in a deal's integration tracker**

Every write to a deal's post-closing tracker is meant to be followed by a summary of what changed and by any new flags, so Claude is instructed to show both each time. The tracker is a YAML file kept under the folder for the deal's code, and running `--init` creates it:

```
~/.claude/plugins/config/claude-for-legal/corporate-legal/deals/[code]/integration-tracker.yaml
```

That file holds the state of `integration-management`, the post-closing M&A skill in the corporate-legal plugin of Anthropic's claude-for-legal repository.